**What are the steps in the data visualization exercise in AI Fluency for Scientists? Do I need several chats?**

One chat is enough. In lesson 33 of the Claude Academy course AI Fluency for Scientists (beta), everything happens in your course chat in Claude:

1. Download an open dataset and attach the file.
2. Send "Tell me in two lines what is in this file."
3. Ask Claude for three visualization ideas, including 3D, animated or interactive figures.
4. Pick one and send "Build idea number [the number of the idea you picked]."
5. Check three values in the figure against the data, and ask Claude to fix any faults.
6. Ask Claude to make the figure more interactive.